**A pairing conversation about thinking blocks and compaction**

Mara was reading a Python helper that runs after a paused threshold compaction, the beta Messages API feature (`compact-2026-01-12`) that replaces older context with a summary in a `compaction` block. She pointed at this filter:

```python
[
    block
    for block in message["content"]
    if block.type not in ("thinking", "redacted_thinking")
]
```

"We promised to keep the last turns verbatim. Why edit them?"

Tomas explained the layout first. The rebuilt list starts with `{"role": "assistant", "content": [compaction_block]}` and continues with the last three messages, meaning the previous exchange and the current user message. It is then sent in another `client.beta.messages.create` call that keeps the `compact_20260112` edit, and that reply gets appended. "Text and tool blocks stay as they were. Only the assistant turn's thinking goes, and if that empties the turn, we drop the turn."

"But what harm does the thinking do?"

"Claude produced it while the full history was present. On models with preserved thinking, those blocks go through a prefix check, and they fail it once a summary stands where the history was. A failed check can cause a 400 error."

Mara asked whether the API could handle the removal. It can, Tomas said: set `prefix_mismatch_behavior` to `"drop_block"` in the thinking block binding settings and send the `thinking-binding-controls-2026-08-01` beta header. Java and PHP spell the setting `prefixMismatchBehavior`, while C# and Go use `PrefixMismatchBehavior`. He added a caveat: on Claude Sonnet 5.5 and Claude Haiku 5.5 this works only with `thinking: {"type": "adaptive"}`, and any other thinking setting on those two models means removing the blocks yourself.